Streaming a Claude response with thinking and then continuing the conversation requires a thinking block whose signature survived the stream. If the block returns to the Claude API with a signature that is empty or cut short, the follow-up request fails with the 400 error "Invalid `signature` in `thinking` block". Let the SDK's helper build the message from the stream. The helper retains the event that matters here, `signature_delta`.